The `build-zoom-phone-integration` skill chains to four sibling skills in the partner-built Zoom plugin of Anthropic's knowledge-work-plugins repository. It points to `oauth` for OAuth setup and token lifecycle, `rest-api` for Phone and account resources via REST, and `webhooks` for event delivery and signature validation. It chains to `contact-center` when the user mixes Zoom Phone and Contact Center. The paths are:

```
../oauth/SKILL.md
../rest-api/SKILL.md
../webhooks/SKILL.md
../contact-center/SKILL.md
```